**Claude Opus 5 compared with Claude Opus 4.8**

Against Claude Opus 4.8, Claude Opus 5 solved 12 more points of tasks and cost 21% more per solved task. Anthropic measured both at their shipped defaults in August 2026 on a 478-problem subset of the SWE-bench Pro coding benchmark, pricing usage as a Claude Platform customer is billed. The Opus 5 figure averages two runs, while the Opus 4.8 figure rests on a single run. This pair is a case where upgrading the model raised the cost of each solved task instead of lowering it.